**Python, Claude API: shortest working snippet to remove an end customer's user profile?**

With the Anthropic Python SDK, create a client and call `delete` on `client.user_profiles`:

```python
client = anthropic.Anthropic()

deleted = client.user_profiles.delete(profile_id)

print(deleted.id)
```

Here `profile_id` holds the `uprof_` ID that you stored when you created the user profile, and the client needs credentials for the organization that created it. The response repeats that ID, which is what `deleted.id` prints, and carries `"type": "user_profile_deleted"`.

The delete is permanent. Stop sending the ID on inference requests first, and expect a `400` if the user profile is attached to a workspace that hasn't been archived.